**Recognizing a project that has no tags yet**

An empty map, `{}`, in the `tags` field tells you that a claude.ai project carries no Claude Enterprise project tags, labels such as `cost_code` set to `CC-4410`. Reading the tags is useful before you change them and afterward as a check, and the `project_tags` response matches the one from setting tags. In the Python SDK, the beta Admin API call that does the reading is `projects.tags.retrieve`:

```python
import anthropic

client = anthropic.Anthropic()

current = client.beta.organization.apps.projects.tags.retrieve(
    "claude_proj_01KGp4eZNug9ri4kE35RSppq"
)

if not current.tags:
    print("No tags")
```